**Troubleshooting seats when adding members to a Claude Team plan**

A Claude Team plan has a total allocation of Standard and Premium seats. These are common problems that come up while filling them.

**"Add member" is unavailable, but seats show as available.** Pending invitations count toward the organization's seat limit. Revoke the invitations that won't be accepted, or have an Owner or Primary Owner purchase additional seats.

**A member belongs to the organization but can't use Claude.** Check their Tier in Organization settings > Members. A member set to "No seat assigned" stays in the organization but has no access to Claude until they are given a seat again. Such members are not the cause of a full seat limit, since they don't count toward it.

**"Premium" isn't offered as a choice.** The seat type selector shown while adding a new member and the Tier dropdown for existing members both list only seat types the plan already owns. A plan with zero Premium seats has to buy at least one first, in Organization settings > Organization and access.

**A purchase prompt appears while adding someone.** This is expected when all seats of the selected type are already assigned. Seats can be bought in the course of adding a member, although purchasing is limited to Owners and Primary Owners.

**A scheduled seat change has disappeared.** Only one scheduled seat change can be pending at a time. Accepting a new invite replaces it, and so does adding seats or submitting another change. If the earlier change is still wanted, submit it again.